A GitHub event trigger, an API trigger or a repository, added while a user fills in the scheduled task form, affects what a Claude Enterprise organization later sees through the Compliance API. Most runs of the resulting task stay out of the remote session list; a run that is part of a project in the new projects experience is the case that can appear. Those three additions are examples of how a user creates a Claude Code cloud scheduled task.